**Q: I'm new to testing prompts. People keep saying I need a "grader". What is that, and what does it give me?**

A grader is the part of a prompt evaluation workflow that judges what the model produced. It takes the model's output and returns measurable feedback, which gives you an objective signal of quality instead of an impression from skimming responses. Claude Academy's Claude with Amazon Bedrock course describes that feedback as typically a number between 1 and 10, where 10 represents high quality and 1 represents poor quality. The 1-10 scale is the usual choice rather than a strict rule, since the defining feature is that the feedback can be measured. The grading itself can be done by code, by another AI model, or by people.